**I'm building an integration on top of the Claude Code Analytics API. Should it identify itself somehow in its requests?**

Yes, through the User-Agent header. Anthropic recommends that integrations calling the Claude Code Analytics API set this header, because it helps Anthropic understand usage patterns. A suitable value gives your app's name, version and URL:

```text
User-Agent: YourApp/1.0.0 (https://example.com)
```

Replace the placeholder name, version and address with your own. Send the header on requests to `/v1/organizations/usage_report/claude_code` on the Claude API, along with the `anthropic-version` header and your Admin API credentials, for example a Console Admin API key in `x-api-key`.